**Q: I upgraded our service to a newer Claude model and every request with `budget_tokens` now fails with a 400. This setting has always worked. What broke?**

Your request uses extended thinking, the mode on the Claude API where `thinking.type` is `"enabled"` and `budget_tokens` sets a token budget for Claude's reasoning. That mode is now a deprecated legacy feature. Claude 4.7 and later models do not support it at all, and they reject any request that uses it with a 400 error rather than ignoring the setting. The recommended replacement is adaptive thinking. Drop `budget_tokens`, change the `thinking` type to `"adaptive"`, and choose an effort level to control how deeply the model reasons.